A developer using a model other than Claude Haiku 4.5 or Claude Sonnet 4.5 cannot rely on context awareness tags, the API-injected notices about total and remaining context window, because only those two models get them. To set an explicit budget on the Claude API, the developer picks a supporting model and uses task budgets, which are in beta.